**What a `"*"` deny rule removes in Claude Code**

Denying `"*"` in Claude Code's permission rules takes away all tools, including the one Claude uses to end a session, because the wildcard matches that tool as well and Claude Code won't leave it standing alone. An allow rule that names the tool explicitly keeps it. It also stays when a deny list strips out all the other tools but has no entry matching it. The tool with this special handling is `EndConversation`.